**What `mcp__session_info__conversation_search` leaves readable**

Adding `mcp__session_info__conversation_search` to `disabledBuiltinTools` in Claude Desktop on third-party (3P) doesn't cut a project chat off from its threads. A project chat is the chat in which Claude starts a thread, a task of the project, for each piece of work. With the name listed, Claude can still read the project's threads in the project chat. In Claude Desktop 20.12914.0 or later, Claude in a thread can also read that thread's project chat and the chat's other threads.